"Yes, and don't ask again" is a choice on the permission prompt that Claude Code shows when Claude asks to run a Bash command. Choosing it gives a standing approval, which Claude Code records as an `allow` rule in `.claude/settings.local.json`, your personal settings file for the project. An `allow` rule sits under `permissions` and names a tool and what it may do, in this form:

```json
{
  "permissions": {
    "allow": [
      "Bash(npm run lint)"
    ]
  }
}
```